Handle labels of an unknown shape as though they were `not_checked`, and content of an unknown shape as though it were `not_sent`. The first rule covers a `sensitivity_labels` object with an unrecognized `type`, and the second covers a `content` object in the same situation. A new `source.client` value or an unfamiliar `reason` is read as `null`. These substitutions are forward compatibility rules for AI security servers, the verdict services behind Inference hooks in Claude Enterprise organizations, the only ones with access to the feature.